**Q: Claude just read a document through the local Microsoft 365 connector in Claude Desktop, and its Purview label is definitely on our block list. What could have gone wrong?**

Check three causes:

1. **The list is misplaced or misspelled.** `sensitivityLabels` belongs directly inside the local Microsoft 365 entry in `managedMcpServers`. It doesn't work inside `toolPolicy`, on another kind of entry, or under a misspelled field name. In that case nothing is blocked and managed devices show no error.
2. **The device runs an earlier Claude Desktop version.** Files are checked starting with version 2.37337.1 and email starting with 5.1231.0. Versions before 2.37337.1 ignore the list.
3. **Microsoft reported no label, or a different label, for the item.** The connector's log records the label IDs it observed, in `observedLabelIds`.